`429 Too Many Requests` has two possible origins when a Claude Tag API request sets up a Slack channel. One is the API's own rate-limit budget for the organization, and the other is Slack's own rate limits. The handling is identical in both cases, and for any other `429` from this API: read the `retry-after` header, wait that many seconds, and resend the request. The Claude Tag API is in beta and restricted to Claude Enterprise organizations.